# Which version of the GenAI conventions Claude spans follow

Because the OpenTelemetry semantic conventions for generative AI are still in development, the exact version matters when you map span data. Spans from the Claude API and the Anthropic SDK track the conventions at the commit of September 24, 2026, `e57c543b`. When those conventions define an attribute for a piece of data, the span uses that `gen_ai.*` name, such as `gen_ai.provider.name`. Anthropic's own attributes, such as `anthropic.workspace.id`, are recognizable by the `anthropic.` prefix.